**Decision guide: what a discrepancy in the TRES–DeBank report may mean**

The `tres-asset-balance-validation` skill in the TRES Finance plugin for Claude Code labels each delta, the gap between the TRES Finance amount and the DeBank amount, as Match (under 1%), Minor (1–10%) or Major (over 10%). The questions below follow the skill's caveats and suggested next steps.

**Has the wallet had recent on-chain activity?** The skill warns of sync lag. Balances in TRES reflect the last sync time, so recent activity may appear as a discrepancy. The report can be re-run with fresh data at any time.

**Is the row a DeFi position?** Underlying tokens from LP, staking and lending positions appear as individual rows in a dedicated purple section, and the two amounts are compared where TRES position data is available. A minor discrepancy on an active LP position is expected, because TRES and DeBank take their snapshots at different times.

**Is the row a native token such as ETH or BNB?** These are matched per chain first, with DeBank's `chain` field mapped to TRES platforms, so by default the row refers to a single chain. Balances from several chains are aggregated only as a fallback, when DeBank returns fewer entries than TRES for the same symbol. An aggregated row carries a note like `"Aggregated: ETH (eth) + ETH (arb)"`.

**Is the status Major?** For any Major discrepancy, the skill suggests drilling down: inspect that specific asset across platforms in TRES Finance to identify which chain is out of sync.